**Briefing: how the proposal-builder skill handles RFPs**

The proposal-builder skill ships in Anthropic's Small Business plugin, which is hosted in the anthropics/knowledge-work-plugins GitHub repository. It regards every form of job discovery that an owner captures between jobs as a normal input, from voice memos and photos to transcripts, drawings and formal solicitations. RFPs, RFQs and solicitations get their own handling.

**The governing view.** The skill treats these as compliance documents before they are pricing documents, because a perfect price on a non-compliant response loses.

**The extraction order.**

1. Submission mechanics: deadline, format, page limits and delivery method. If one of these is missed, nothing else matters.
2. Mandatory qualifications: licenses, bonding, insurance limits, certifications and past-performance minimums.
3. The actual scope of work.
4. Evaluation criteria and their weights, which show what the response should emphasize.
5. Terms that carry cost: liquidated damages, retainage, payment timing, warranty length and prevailing wage.

**The check before drafting.** Claude is told to run a go/no-go before it writes anything and to speak up at once if the owner cannot meet a mandatory qualification. The skill's reasoning is that a full response to an RFP from which the owner is disqualified wastes an evening, and these owners do not have spare evenings. Its example message reads:

```
Go/no-go: This requires a USD 2M umbrella policy and you carry USD 1M. That's
disqualifying unless you can bind additional coverage before the 8th.
Worth checking before I write the rest?
```